Langfuse Observability is a plugin listed in the Claude marketplace at claude.com/marketplace/plugins/langfuse-observability, where it carries the description "The Langfuse x Claude Code Observability Plugin". It does two things. First, it instruments Claude Code sessions, meaning it adds tracing to them, and that tracing is OpenTelemetry-compatible. Second, it sends the resulting trace data to Langfuse.